**Q: We want several sessions going at once, maybe across a few machines. How does the OpenShell quickstart scale, and is there a catch?**

In the anthropics/claude-quickstarts OpenShell demo, each poller handles one session at a time, so you run `./start.sh` in as many terminals as you want concurrent sessions. The self-hosted environment is a queue and spreads sessions across those pollers.

Adding hosts works as well, with one catch. A sandbox lives on one host's gateway, the local NVIDIA OpenShell service that creates sandboxes. If a different host claims a follow-up message for a session, that work starts with an empty `/workspace`.